**Claude Code Action and its two modes**

Claude Code Action, kept in the GitHub repository anthropics/claude-code-action, is a GitHub Action with two modes of operation. In tag mode, Claude responds to `@claude` mentions on issues and pull requests. In agent mode, it runs a task given through the `prompt` input. The mode is auto-detected: `detectMode()` in `src/modes/detector.ts` picks "agent" when `prompt` is provided, and picks "tag" when the run was triggered by a comment or issue event containing `@claude`.